A language-tutoring marketplace pasted one public key into its configuration file to check the signatures on login tokens. The developer now wonders how to pick properly, since the published set holds several keys of different types.

Signing in with Claude (in beta) publishes its signing keys at the discovery document's `jwks_uri`, which is `https://identity.anthropic.com/users/jwks.json`. Apps should fetch keys there and avoid hardcoding them. The set has P-256 elliptic curve keys for ES256 signatures and RSA keys for RS256 signatures, and every key is labeled with a `kid` and an `alg`.

The ID token, the signed JWT that identifies the person, says which key signed it: its header carries that key's `kid` and `alg`. The marketplace reads both values, selects the matching key from the set, and accepts only the algorithm its app is set to, except during a switch.